`inMeetingServiceListener()` is the event-handling method of Client View, the full-page integration option of the Zoom Meeting SDK for Web that is built on the global `ZoomMtg` object. Component View, the embeddable option whose client is created with `ZoomMtgEmbedded.createClient()`, handles events differently and relies on the pair `on()` and `off()`. Event handling is one of the points on which the two views' APIs differ.